The lead-triage skill in Anthropic's small-business plugin offers call times by asking "Propose call slots for any of these?" If the owner says yes, Claude is to check Calendar for open 30-minute windows in the next two business days, avoiding slots with existing events within ±15 minutes, and propose two options per lead. It must never create calendar events without explicit owner approval. If Calendar is unavailable, Claude asks the owner for two or three windows they can offer and uses those instead of inventing times.